The curl install command for `ant`, the Claude Platform CLI, can be used on Windows by running it inside Windows Subsystem for Linux (WSL):

```bash
curl -fsSL https://platform.claude.com/install/ant.sh | sh
```

This setup comes with one rule about where programs run. Once you have signed in with the CLI inside WSL, run your code inside WSL as well, so that the code finds that sign-in.